**Can I flip thinking on and off in the middle of a conversation on the Claude Messages API, and what does that cost?**

You can change `thinking.type`, the field that turns Claude's up-front reasoning off, but do it between turns. Don't change it during a tool loop, while Claude is still calling tools and receiving results within a turn.

Expect two effects on cost. First, the change makes cached messages miss the cache. Second, turning thinking off doesn't make earlier reasoning free: thinking blocks kept from previous turns are still billed as input. For example, if you move a Claude Haiku 5.5 conversation to `disabled`, wait until the tool loop has finished and account for both effects.